**Q: I've read plenty of reports whose "next steps" are a bare to-do list. What does a recommendation look like in the growth-pulse skill from Anthropic's Small Business plugin?**

Each one has three parts. Under the heading "Do these three things", the skill's output template has every item name an action, explain why by citing the number, and state what the action is worth:

```
1. **<Action>** — <why, citing the number> · <what it's worth>
```

The template's made-up example shows all three. The action is "Fix quote-stage follow-up." The reason is that 56 quoted deals went nowhere last month. The worth is about USD 10,000, from recovering even a quarter of those deals at an average deal of USD 740.